**Still learning the platform here. Thinking titles have their own data-handling terms, but which of my calls do those terms actually attach to?**

They attach to calls to the `/v1/messages` endpoint that use `display: "titles"`. That endpoint is the Messages API, and `display` is the setting inside the `thinking` field that asks for titles, the short status lines streamed while Claude thinks. In a Python SDK request the setting looks like this:

```python
thinking={"type": "adaptive", "display": "titles"}
```

For those requests, the terms are: eligible for zero data retention (ZDR), with restrictions applying to Covered Models, and not eligible for HIPAA. The feature is in beta and needs the `thinking-display-titles-2026-12-01` header, which returns a 400 error when a HIPAA-enabled organization sends it.